**An intruder got into the VM that runs our tunnel stack, and there's a chance they lifted a Tunnels API key too. The MCP tunnel is a Claude Enterprise research preview one showing a Beta token. What's the sequence?**

For a research preview tunnel whose page shows a Beta token or says "Use connect tokens for this tunnel":

1. An Owner revokes each active key on the **Tunnels** page with **Manage keys** under **Tunnels API**.
2. Because a host could be exposed, follow the procedure for a compromised MCP tunnel, which includes the check of each tunnel. A cluster or an Owner's account is handled the same way.
3. Then handle the key: treat each tunnel's Beta token as exposed, follow the beta tunnel steps for any tunnel marked "This is a beta tunnel," and check each tunnel.